Priya runs the data platform at a logistics firm and is planning next quarter's model choices. She wants to know whether moving to Anthropic's most capable class of models changes what happens to the text her systems send and receive.

Anthropic's data retention policy for covered models answers this. Covered models are Mythos-class models, plus future models with similar capabilities that Anthropic designates as covered. From the policy's effective date of June 9, 2026, prompts submitted to these models and outputs generated by them are retained for 30 days to support Anthropic's safety work. The rule holds on every platform where covered models are offered, so choosing a different cloud provider does not avoid it. Any workload that Priya keeps on other Claude models is unaffected and stays under the current terms.